**Helm failure cases for MCP tunnel setup: first install and upgrade**

The Helm procedure for rerunning setup on a Claude Enterprise MCP tunnel treats a failed first install and a failed upgrade differently. Check the history first:

```bash
helm history mcp-tunnel -n mcp-tunnel
```

A result containing only a failed revision 1 means the first install failed. Remove the release and then install the chart again:

```bash
helm uninstall mcp-tunnel -n mcp-tunnel
```

For a failed upgrade, no uninstall takes place. The release stays, and you run the same `helm upgrade` once more.